# User complaints after an upgrade to 0.20.0, traced to their causes

The server for self-hosted Claude Managed Agents can start normally on 0.20.0 while users still notice differences. These complaints point to specific changes.

**"Our agent lost its fast mode speed."** After an upgrade from 0.16.0 or earlier, check whether it uses fast mode with Claude Opus 4.8, or with any model on Amazon Bedrock, Microsoft Foundry, or a `bedrock-invoke` model gateway. Such agents run at standard speed with no error until they meet the fast mode requirements. You also can't save one or override a session's model with fast mode.

**"Long sessions fail."** From 0.17.0 or earlier, a model gateway, proxy, or inference provider may be refusing compaction requests. List each model ID under `compaction.summary_triggers` with 60% of its context window as the token count.

**"Requests are throttled on Bedrock."** From 0.16.0 or earlier, requests for 128,000 output tokens on `claude-opus-4-6` or `claude-opus-4-7` may be refused or throttled by Amazon Bedrock or a model gateway. Set `max_tokens: 64000` for those models under `models.settings`.

**"The agent has the wrong permission on a memory store."** The client probably sends `access` as a number. The numbers traded meanings after 0.16.0, and the other permission is granted without an error. Send `read_only` or `read_write`.

**"The live view stopped updating."** Two closures produce no error. A stream ends after 10 minutes with no event in releases after 0.16.0, when the turn might still be running. It also ends 1 minute after a single sign-on token expires in releases after 0.17.0, while the turn continues. The client should reconnect, using a fresh token if needed, and list past events.